A concert hall's app drafts programme notes with the Claude API, pulling facts from the hall's own document collection. Every test case asks about Beethoven, Mozart or Brahms, and the developer wants to know whether the document search really works.

These cases cannot show it. A model may answer questions about real, named entities from parametric memory, the knowledge absorbed in training, even when the intent is to test retrieval or tool use. An eval audit calls such a case "answerable from memory." When the goal is to learn whether the model can do the work, the subjects need to be obscure or synthetic enough that recall alone does not carry the answer. The developer invents a composer, writes a biography and premiere dates for her, adds them to the collection and asks about those. A correct answer then depends on finding the documents.